No HIPAA eligibility, and no eligibility for zero data retention (ZDR) apart from self-hosted Managed Agents under Legacy ZDR: those are the data handling terms of Claude Managed Agents, a beta on the Claude API and Claude Platform on AWS. The terms attach to specific paths in the API. A request falls under them when it goes to `/v1/environments`, to `/v1/sessions` or to `/v1/agents`.